Claude models numbered 4.6 or lower, when called on Amazon Bedrock, stay on whatever Claude API version they use now, since `2026-10-21` is not available for them on that platform. What staying put means depends on the client. With an Anthropic SDK, keep the SDK version that is installed today. Where the code sets the API version itself, continue to send the current value. Moving these calls to `2026-10-21` requires switching them to a Claude 4.7 or later model first.